**Q: I assumed the Python Agent SDK ignores settings on disk unless I opt in. Is that right, and if not, how do I switch them off?**

It is the other way around. `ClaudeAgentOptions.setting_sources` controls which filesystem settings load, and its default of `None` follows the CLI defaults, which load all sources. One exception applies: with `skills` set and `setting_sources` unset, only user and project sources load. An empty list disables user, project, and local settings.

```python
from claude_agent_sdk import ClaudeAgentOptions

options = ClaudeAgentOptions(setting_sources=[])
```

Some inputs are read regardless of this option. Endpoint-managed policy loads either way, and server-managed settings are fetched when the session authenticates with an organization credential on an eligible configuration.